**Q: New here. Can any Claude customer read project tag keys through the API, and is that generally available?**

No on both counts. The Admin API for project tags is in beta, and the beta is for eligible Claude Enterprise organizations. Get Project Tag Key (`GET /v1/organizations/apps/project_tag_keys/{project_tag_key_id}`), which returns one tag key that an organization defined in claude.ai, is part of that API and shares those limits.

If your organization doesn't have access to project tags, the call returns `404`. An organization that does have access still needs to send the beta header `anthropic-beta: ce-project-tags-2026-10-09` on every request and to authenticate with an organization-level Admin API key holding the `read:project_tags` scope.